`morning-plant-pulse`, the unattended overnight skill in Claude for Manufacturing, neither drops a row nor joins it silently when plan and output spell a part differently. Claude shows the variance labelled provisional, shows both spellings verbatim, and lists each normalization it relied on (each adjustment that makes the spellings match) as "proposed, awaiting approval." Normalizations already on the plant profile's `### Approved normalizations` list are used as they stand. Each overnight run rebuilds the dataset, so that list is what carries an approval from one night to the next.